Two colleagues disagree about their account-briefing agent. Ines, an account manager, reads each briefing before a renewal call and values the caveats. Kofi, a data engineer, wants the results flowing into his pipeline without anyone retyping them.

Their agent uses the Claude Agent SDK, which can return prose or use structured outputs, meaning JSON validated against a schema the developer defines. The right choice depends on who consumes the output. Prose is better for human review, because a 200-word briefing with nuance doesn't compress into five fields. JSON is better for automation, because output that feeds a pipeline needs structure. Ines's pre-call reading calls for prose, and Kofi's pipeline calls for structured outputs.